An engineer's agent impressed everyone in a demo from her laptop, and now her manager wants a score the team can trust. Anthropic's article "Don't let infrastructure slow down your agent build" says a laptop is where the first version usually runs, and that this works for a demo. Evaluation needs far more runs: for the article's hypothetical invoice agent, 100 test cases with five trials each is already 500. The article calls for a shared agent runtime, a common place to run the agent at scale. Without one, a few hundred runs in sequence are too slow, state is hard to maintain between errors, and nobody else can reproduce the result. The score also means less, because the environment that was tested is not the one that gets deployed.